`skill_version` is an optional, nullable string on four skill activities in the Claude Compliance API feed at `GET /v1/compliance/activities`, and its meaning changes with the activity type. On `claude_skill_created` it is the version that was created. On `claude_skill_deleted` it is the latest version the skill had when it was deleted. On `claude_skill_replaced` it is the version after the replacement. On `claude_skill_security_scan_completed` it is the version that was scanned.